A help-desk bot for a bicycle shop needs to restore a "keep replies brief" rule that vanished when old messages were summarized. The developer's instinct is to insert it immediately below the summary.

That position is wrong. With Claude API on-demand compaction (beta `compact-2026-09-04`), a system message between the `compaction` block (the signed summary) and the kept turns breaks the kept turns' thinking. Lost instructions or tool changes belong in a `role: "system"` message on the first request that adopts the block, directly after that request's new `user` turn, which itself follows the kept turns. In Python:

```python
messages = [
    {"role": "assistant", "content": [compaction_block]},
    *kept_turns,
    {"role": "user", "content": "Do you have it in blue?"},
    {"role": "system", "content": "Keep replies brief."},
]
```

On all later requests, that system message remains exactly where it was placed.